# Worked example: moving a Claude Pro plan bought through the Apple App Store

Priya subscribed to Claude Pro in the Apple App Store using her work email, and her company has now invited her to its Claude Team organization. The steps below apply equally to Max and Ultra plans bought through Apple.

**The move.** While accepting the invite, she chooses "Bring my work to [your organization]." Had she skipped that, or been joining without a Team invite, she would open Claude on the web or in Claude Desktop, go to Settings > Account and select "Move to [your organization]." She isn't offered "Start fresh," the option that closes a personal account and moves nothing, because it becomes available only after the App Store plan has ended.

**The subscription.** Her Pro plan keeps running. Apple doesn't let third parties cancel, so Anthropic can't cancel or refund it. Priya cancels in her Apple ID settings and sends any refund request to Apple. If she forgot, Apple would continue to charge her even once the personal account was gone.

**The weeks after.** Her personal account closes a few weeks after the move and is then deleted per Anthropic's data retention practices. Suppose she starts a chat there during that window. It will usually move to the organization too, and the organization can access it.

**Her credits.** A migration refunds credits bought directly from Anthropic but not credits bought in the mobile apps, so the ones she purchased in the iOS app aren't returned. Any credits she buys after the move aren't refunded either.